**A treasurer wants slides and a spreadsheet, not paragraphs**

A neighborhood association app uses Claude on Amazon Bedrock to summarize monthly dues and repairs. Board members keep asking for a slide deck and a workbook, which the lone developer assembles by copying text. He also has no clear view of how close the app runs to its limits, and his model questions go through an intermediary.

Migrating to Claude Platform on AWS adds three things that fit. Agent Skills handle document generation in PowerPoint, Excel, Word and PDF formats, which covers the deck and the workbook. The Claude Console, which he signs in to through the AWS Console, gives quota visibility and usage analytics. Support comes directly from Anthropic, which operates the platform. The move itself requires integration changes, including the base URL, the model IDs and the SDK client.